When a task depends on your calendar, email, or files, on a public channel in your workspace, or on an attachment, image, or pasted text, Claude can use all of that material in one place: a direct message (DM) in Claude Tag. Each kind arrives differently. Your own connectors supply the personal tools, naming a public channel lets Claude search it, and anything else is whatever you add to the thread.